**Q: A colleague told me the Claude for Healthcare plugin ships with ten skills. Is that count right, and what are they called?**

Your colleague has it right. The Claude for Healthcare plugin in the anthropics/healthcare GitHub repository contains ten skills, meaning procedures that Claude reads when a task calls for them:

1. clinical-note-extract
2. clinical-trial-protocol
3. contracts
4. doc-extract
5. fhir
6. fhir-developer
7. fraud-detection
8. icd10-cm
9. prior-auth
10. procedure-coding

Two of the names are easy to confuse: fhir and fhir-developer are separate skills, the first for connecting to a hospital's FHIR server and the second a guide to FHIR API development. All ten come in the single `healthcare` plugin.